**Q: Were actual nonprofit staff involved in building the Claude for Nonprofits plugin, or was it designed without them?**

Nonprofit staff were involved. Anthropic built the plugin's skills with its Design Partner Circle, a group of about 30 organizations. Members range from small teams serving one region of the United States to international organizations operating in dozens of countries. They work on education, economic mobility, health, humanitarian response, and more, and many are funders themselves. In fall 2026, fundraisers, operations leads, and chiefs of staff at many of these organizations tried early versions on real work and reported what wasn't working. Anthropic says it updated the skills based on that feedback before the October 26, 2026 release.